**Q: What does hooking Benchling up to Claude actually get me?**

The Benchling connector, also called the Benchling integration, links Claude to the data in your Benchling R&D platform. You ask a question in ordinary language, and Claude replies with a clear summary that includes links back to where the information came from: the experiments, notebooks and structured records in Benchling. You can follow those links to check the summary against the originals. Your organization's existing Benchling access permissions remain in effect throughout, so connecting Claude doesn't change who is allowed to see which data.